**I'm new to these. Am I right that a 3P update is a detailed report meant for the engineers on my own team?**

No. The 3P updates guide in the internal-comms skill of Anthropic's anthropics/skills repository describes a different reader and a much shorter document. A 3P (Progress, Plans, Problems) update is written mainly for executives, leadership and other teammates, and it assumes they have some context on what the team does, but not a lot. Length is kept tight for that audience. The guide calls for something "very succinct and to-the-point" that a person can read in 30–60 seconds or less.